**"PR Steward isn't available for your organization." Are we locked out?**

*Claude Ship shows this while I'm setting up PR Steward for our GitHub repos. I take it that means we simply can't have the feature?*

Not necessarily, because there are two things to check first. Begin with the PR Steward requirements and see whether your organization meets them. Next, look at the **Runs for** setting. If its value is **Listed users only**, add a username. The message is one of those that appear on the **Claude Ship** page at https://claude.ai/admin-settings/claude-ship during setup, so go back to that page after the change and see whether it still shows.